**Recognizing a server tool call (Claude Messages API)**

An `id` that begins with `srvtoolu_` and continues with letters, digits or underscores (`^srvtoolu_[a-zA-Z0-9_]+$`) identifies a server tool call in the Claude Messages API. The call's `name` comes from a fixed set. Two names cover the web (`web_search`, `web_fetch`), three cover code execution (`code_execution`, `bash_code_execution`, `text_editor_code_execution`), and two cover tool search (`tool_search_tool_regex`, `tool_search_tool_bm25`). An `input` object completes the required fields. The content block that holds all of this has the type `server_tool_use`.